Cowork sessions can be among the things that the Compliance API's Delete project removes from a project in the new projects experience. If the project's owner opened a claude.ai chat from one of those removed sessions, that chat can stop taking messages. Claude Enterprise organizations should not rely on the chat remaining after the call. Exporting the owner's chats beforehand, found through List chats with the owner's ID in `user_ids[]`, preserves what must be kept.